**Quick list, please: where does an Admin API key work in the Anthropic Terraform provider?**

On the Claude API, it is accepted for five kinds of organization resource: workspaces, workspace members, external keys, OpenTelemetry destinations and organization user data sources. Three of those carry a caveat. When you change workspace members, external keys or OpenTelemetry destinations, use a token with the `org:admin` scope instead.

The key is not accepted for service accounts, workspace service accounts, federation issuers, federation rules or federation rule workspaces, because those endpoints need an `org:admin` token. It also can't manage Claude Managed Agents resources such as `anthropic_beta_agent`, which take a workspace-level credential, for example a workspace-scoped Developer API key.